Dmitri builds desktop accounting software, and his team keeps the code on the Windows drive. He has been running Claude Code through WSL out of habit, and searches there are slow and sometimes come back with fewer results than the code contains. Moving the project into `/home/` is not an option for him.

Claude Code on WSL can suffer disk read performance penalties when it works across file systems, such as reading a project under `/mnt/c/`. For someone in Dmitri's position, one option is to run Claude Code natively on Windows instead of through WSL, which offers better file system performance. In the meantime, he can also limit each search to named directories or file types so that fewer files are searched.